A person who would rather not speak on the phone still has ways to use the crisis support that Claude points to. Typing is possible with many crisis helplines, because they accept texts or online chats in addition to calls. There is also a digital option: a short personal plan for getting through moments when thoughts of suicide or self-harm come up. That optional tool is the safety plan provided by Koko, and it does not substitute for crisis support.